**Q: I'm new to the MCP connector, writing in Go. Claude Opus 5.6 didn't like my server's name, so I changed it in the server list. Is that the only place?**

There's a second place. For new conversations, a rejected server name has to be renamed in both the server list and the tool list. In the Go SDK those fields are `MCPServers` and `Tools`.

The spellings differ across Claude API SDKs. The base names are `mcp_servers` and `tools`. Java and PHP use `mcpServers`, C# uses `McpServers`, and C# shares `Tools` with Go.

Pick a short name of ASCII letters, digits, hyphens, and underscores, such as `example-mcp`. A conversation that's already running needs a further step: the `server_name` (`ServerName` in Go) of each `mcp_tool_use` block you send back must be renamed as well.